**Post-mortem: where written guidance helped or failed in run1-toml**

In run1-toml, the first dogfood run of Anthropic's code-migration-kit-with-claude-code, Translation A ported toml 0.10.2's `encoder.py` to TypeScript using the kit's rulebook and an inventory of notes on the Python code. Translation B was a scratch baseline. The run's difference report shows three states that the guidance was in.

**Silent.** A carried SILENCE markers at points where the guidance gave no answer. The report confirmed 9 markers covering 8 distinct questions, since the ValueError question appeared twice, and verified all 8 as genuine silences in the rulebook or inventory. One defect shipped with no flag at all. Python's `_dump_str` crashes on a leading control character, but A neither crashed nor corrupted the string identically; it emitted `"01xundefined"`, and that row was ruled "both wrong".

**Mis-specified.** Inventory rows asked for a "plain-object guard" and then defined it as an exclusion list ("not a tz.ts class instance"), which does not test for a plain object. A's `isTable` therefore treated any object other than an array, null, tz class or `CommentValue` as a table and recursed into arbitrary class instances. B's prototype check, `proto === Object.prototype || null`, left instances as stringified leaf values, as Python's `isinstance(x, dict)` does, and was ruled "native right". The report described A's defect as unreachable in decoder-produced data but wrong for user-supplied data, and queued Amendment 6.

**Precise.** The inventory row for encoder.py:260 explicitly forbade deleting the flatten-loop branch in `TomlArraySeparatorEncoder.dump_list`. A declared `t: Array<string|number|(string|number)[]>` so that strict tsc would accept the branch. The report credited the row with anticipating exactly the case of a subclass whose `dump_value` returns an array.